A data engineer's skill earned a **Pass** in Claude Desktop last month. Since then he has been opening the skill's folder on his laptop in a text editor and tweaking the scripts there, because it's quicker than going through the app. His team lead assumes those tweaks are reviewed like everything else.

They aren't. In Claude Desktop on third-party (3P), skill scanning has a model look for signs that a skill or plugin is malicious, and each save in the app starts a new scan. Changes that someone makes directly to the files of a skill or plugin on disk fall outside it, whether the engineer or anyone else makes them. Last month's **Pass** applied to the text that was scanned then, and no scan has read the lines edited on disk afterward.